**Does a personal key get around your role in Terraform?**

Swapping a login for an API key of your own won't lift role restrictions on Claude Managed Agents resources. When the Anthropic Terraform provider uses a personal key scoped to a workspace on the Claude API, your role still limits it, including on skills and on reading environments. For logins, the role requirement varies by resource. Memory stores and memories are open without a developer role, whereas even viewing a skill (`anthropic_skill`) takes developer or above.